Paying fast mode prices by accident is possible after moving Messages API traffic from Claude Opus 4.8 to `claude-fable-5-2`. Claude Fable 5.2 supports fast mode, and a leftover `speed: "fast"` in a request template or shared configuration can put those calls into it at its own rates. Search the request-building code before the switch. If the setting is absent, nothing has to be done, because Claude Fable 5.2 runs in fast mode only when a request opts in. If it is present and fast mode isn't wanted, delete the `speed` parameter.